Declining trigger accuracy and coexistence conflicts are two evaluation signals for Agent Skills on Claude, and each has its own response. Trigger accuracy concerns whether a Skill activates for the right queries only. When it declines, update the Skill's description or instructions. A coexistence conflict arises when one Skill degrades others, and it is handled by consolidating the overlapping Skills or narrowing descriptions.